**Combining `/commit` and `/commit-push-pr`**

`/commit` and `/commit-push-pr` are two slash commands in Anthropic's Commit Commands Plugin, and the plugin's README suggests using them at different stages. `/commit` is for use during development, where it creates individual commits. `/commit-push-pr` comes when the work is ready, and it commits, pushes and opens a pull request. The README's feature branch workflow shows the order:

```bash
# Develop feature across multiple commits
/commit  # First commit
# More changes
/commit  # Second commit
# Ready to create PR
/commit-push-pr
```